Claude Sonnet 4.6 (`claude-sonnet-4-6`) code on the Messages API meets one dominant change on Claude Sonnet 5.6: thinking is always on, including in requests that never ask for it. Three kinds of settings return errors on the new model: thinking budgets, sampling parameters (`temperature`, `top_p`, and `top_k`), and forced tool use (tool choice `any` or `tool`). Claude Sonnet 5.6 has a lower price per token, but identical text produces about 30 percent more tokens.